A marketer whose question was not anticipated by a dashboard used to have two options: wait for a technical colleague, or do the export-and-reconcile work manually. That gap is what the Supermetrics Claude connector was built to address, according to Anthropic's case study on the company. The limitation was summed up there by Supermetrics founder and co-CEO Mikael Thuneberg, who said that dashboards "answer the questions their designer anticipated, and nothing else," because they "are fixed."